`[]anthropic.MessageParam` is the slice in which a caller of the Anthropic Go SDK keeps a conversation's history for the Claude API. Each `client.Messages.New` call receives it in the `Messages` field. Between calls it grows by two entries, Claude's reply first and the user's next turn second:

```go
messages = append(messages, message.ToParam())
messages = append(messages, anthropic.NewUserMessage(
	anthropic.NewTextBlock("My full name is John Doe"),
))
```

In this snippet, `message` is the response returned by the previous call.